Five problems belong near the top of a license review memo: a dependency whose license is unknown, a license file that contradicts the file headers, licenses combined incompatibly, a non-OSI license presented as open source, and a license that changed between versions. Claude is told to call out any of these failure modes in a top-of-memo section by Step 5 of the `/oss-review` skill, which ships in the ip-legal plugin of Anthropic's claude-for-legal repository.